The launcher file is the program that an organization names so that Claude Desktop on 3P starts Claude Code through it, an arrangement called a corporate launcher. Two problems with this file keep a Code session from starting: the file is missing, or it isn't executable. An administrator should confirm that the file exists and can be executed on the machine where the session runs, which is the macOS or Linux device for a local session and the macOS or Linux host for a session over SSH.